A terminal coding assistant prints the clock time and current folder into its system prompt. Whenever the user switches worktrees, the agent's earlier reasoning stops carrying over.

On Claude API models with preserved thinking, such as Opus 5.5 and later, each `thinking` block is checked against the `system` prompt, tools and messages that preceded it, so a changing value there invalidates it. Facts that vary by session or request belong outside `system` and outside the opening message: date and time, the user or account line, working directory, environment, instruction files only the developer controls, feature flags, and model and client version.

State them once, in the first user turn or in a `role: "system"` message appended after it. From then on, append only what changed:

```json
{"role": "system", "content": "Primary working directory: /repo/worktrees/x (was /repo)"}
```

This message must follow a user message, or an assistant message ending in a server-tool result.